No Claude Mythos model is listed for adjustable token spending on Claude Platform on AWS, but the other families are covered identically in the Messages API and in Managed Agents. The covered models are Claude Fable 5.2, 5.1 and 5; Claude Opus 5.6, 5.5, 5, 4.8, 4.7, 4.6 and 4.5; Claude Sonnet 5.6, 5.5, 5 and 4.6; and Claude Haiku 5.5. This adjustment is called effort. Messages API requests carry it as `output_config.effort`, while Managed Agents takes `effort` on the agent's model object or in a session's model override.